To tell the Claude API which CMEK external key config to modify, a request puts the key's ID in the URL rather than in the body. That ID is a string of at most 2048 in length and fills the `external_key_id` path parameter of the beta Update External Key endpoint, which has no other path parameters. A request may additionally carry the optional `anthropic-version` header, for example `anthropic-version: 2026-10-21`.